**Getting an unpublished plugin into claude.ai and Cowork for testing**

An author who needs to see how a Claude plugin behaves in chat on claude.ai and in Cowork first has to get it onto their own account. The route is a zip archive. Compress the plugin folder, the one containing the skills, connectors, commands or agents, and then visit https://claude.ai/customize/plugins/yours, the page that lists your plugins. The option to select there is **Add > Upload plugin**, followed by the zip. One caution applies: a top-level `bin/` directory stops claude.ai and Cowork from installing a plugin at all.